ECDSA on curve P-384 is the recommended key for a certificate authority (CA) that you generate from scratch for an MCP tunnel in Claude Enterprise. It also suits the **Your own CA** certificate option, whose key rule has two parts. The key has to be ECDSA, which excludes RSA, and the key can't be protected by a passphrase.